Getting an agent like `gl-reconciler`, `market-researcher` or `pitch-agent`, or a vertical skill bundle like `equity-research` or `investment-banking`, into Claude Code takes a `claude plugin install` command whose argument ends in `@claude-for-financial-services`. The README's sequence puts two steps ahead of that: registering the marketplace, then installing the core skills and connectors.

```bash
claude plugin marketplace add anthropics/financial-services
claude plugin install financial-analysis@claude-for-financial-services
claude plugin install gl-reconciler@claude-for-financial-services
claude plugin install equity-research@claude-for-financial-services
```

These plugins come from Anthropic's Claude for Financial Services repository.